A product manager testing an employee handbook assistant notices that the same vacation-policy sentence appears three times at the bottom of one answer, numbered 1, 3 and 4. The developer had simply raised a counter for every reference that came back.

The fix appears in the Claude Cookbook's Citations notebook, whose Python function `visualize_citations` formats results from the Claude API citations feature (the notebook uses `claude-sonnet-5-5`). It builds a key from the document title and the cited text, so the same passage from the same document reuses one reference number:

```python
doc_title = citation.document_title
citation_key = f"{doc_title}:{cited_text}"
if citation_key not in citations_dict:
    citations_dict[citation_key] = citation_counter
    citation_counter += 1
citation_num = citations_dict[citation_key]
text += f" [{citation_num}]"
```

`citations_dict` starts empty, `citation_counter` starts at 1, and `cited_text` is the citation's text after whitespace cleanup. Identical wording from two differently titled documents gets two keys, and therefore two numbers.